Five meeting action items go in, and a list of one comes out. If each item in the schema ends with a long free-text `note`, that layout can be the cause on models that support Claude structured outputs, including `claude-sonnet-5-6`. Mark `note` as required, permitting `null` when some items might have no note, and place a brief required property such as `owner` below it. This early stop of an array is a known issue in JSON outputs.